**Why did the units vanish from my Claude Code metrics in Prometheus?**

*With OTLP, `claude_code.cost.usage` had a USD unit. After I switched to Prometheus it has none. Is my export broken?*

Nothing is broken; this is intended. When `prometheus` is the only value in `OTEL_METRICS_EXPORTER`, Claude Code strips the `USD`, `tokens`, and `s` units so that the scrape remains valid Prometheus text format. That affects the cost, token, and active time metrics. The metric names themselves stay the same. A configuration listing more than one exporter retains the units:

```bash
export OTEL_METRICS_EXPORTER=prometheus       # units omitted
export OTEL_METRICS_EXPORTER=otlp,prometheus  # units kept
```

Cost is still measured in US dollars and active time in seconds; only the unit label is missing.